**The MCP File Uploads Working Group**

The File Uploads Working Group is continuing its work on scoped file operations and filesystem-like resource semantics, according to the Model Context Protocol (MCP) roadmap last updated 2026-11-16. The filesystem-like semantics named are range reads and hierarchical listing. This work is mentioned within the Improved Primitives priority area, in addition to the deliverables assigned to the Core Primitives Working Group. Like everything on that roadmap, it reflects current thinking and is not a firm commitment.